**Choosing the name of a file that an MCP App saves**

For a user to receive a file called `report.csv` from an MCP App running in Claude, the app writes `file:///report.csv` as the file's address. Whatever follows the final slash is used as the name, and it should include both a name and an extension. That address is the `uri` field of each item in the `contents` of `app.downloadFile`. The extension has a second effect: when it appears on Claude's blocked list, as `.exe` and `.js` do, Claude refuses the whole request.